**Can I ask for a particular lease duration when sending a work item heartbeat on the Claude API?**

Yes. The beta Record Heartbeat endpoint for self-hosted sandbox environments (`POST /v1/environments/{environment_id}/work/{work_id}/heartbeat`) takes an optional query parameter, `desired_ttl_seconds`. It is a number stating the TTL (time to live) you would like, in seconds.

To learn what the lease actually received, read `ttl_seconds` in the response. That field gives the effective TTL applied to the lease, so rely on it instead of assuming your requested value was used. The pre-built environment worker in the SDKs and CLI sends heartbeats automatically, so this matters mainly if you call the endpoint yourself.